Text pasted into Claude's memory import flow has its key information extracted by Claude, which saves separate memory entries. The process begins when the user clicks "Add to memory". Since imports are experimental and under active development, some memories from the previous AI provider may fail to be incorporated. The memory panel is where the stored entries can be checked.